`custom_tool_use_id`, `tool_use_id` and `mcp_tool_use_id` are the fields that link Claude Managed Agents (beta) result events to their tool calls. They belong to `user.custom_tool_result`, `agent.tool_result` and `agent.mcp_tool_result` respectively. The TypeScript reference custom tool loop reads the matching field and marks that call closed in its `states` map:

```typescript
case "user.custom_tool_result":
  states.set(event.custom_tool_use_id, "closed");
  break;
case "agent.tool_result":
  states.set(event.tool_use_id, "closed");
  break;
case "agent.mcp_tool_result":
  states.set(event.mcp_tool_use_id, "closed");
  break;
```